For Facebook and Instagram advertising from Claude, including click-to-WhatsApp, Messenger and Instagram Direct ads as well as Instagram post ads, the Claude marketplace lists a dedicated component. Lead forms, audiences, pixels, conversions, campaigns, ad sets and ads also fall within its description. The component is named `meta-ads`, and it ships as part of the Social Ads by OG plugin.